Before a quarterly planning meeting, a product marketer needs growth figures and analyst opinion on rival firms, with some indication of how far each finding can be trusted. She works in Claude Code and would like a dedicated helper for it.

Anthropic's "Skills explained" guide offers a sample subagent, an independent agent with its own context and tool permissions, named market-researcher. Its tools are Read, Grep and Web-search, and it is meant to be used proactively for competitive analysis.

```
name: market-researcher
description: Research market trends, industry reports, and competitive landscape data. Use proactively for competitive analysis.
tools: Read, Grep, Web-search
---
You are a market research analyst specializing in competitive intelligence.

When researching:
1. Identify authoritative sources (Gartner, Forrester, industry reports)
2. Gather quantitative data (market share, growth rates, funding)
3. Analyze qualitative insights (analyst opinions, customer reviews)
4. Synthesize trends and patterns

Present findings with citations and confidence levels.
```

The last line answers her concern about trust, since it asks for citations and confidence levels. The guide marks subagent configuration as Claude Code/SDK only.